# Review: a draft Claude Desktop rollout plan for Claude for Government on Windows

The bootstrap address (`bootstrapUrl`) tells Claude Desktop where to reach Claude for Government. The draft handles it in three ways that need changes.

**Draft item 1: "Pilot devices were set up in the app's configuration window. Push them a profile containing only `desktopHome`."**

A profile that sets a key such as `desktopHome` or an `otlp*` telemetry key without `bootstrapUrl` leaves the app showing only the claude.ai sign-in screen, even though those devices were configured in the app. Add `bootstrapUrl` to this profile or remove the profile, then fully quit and reopen the app.

**Draft item 2: "Point `bootstrapUrl` at our own alias hostname."**

An agency-operated alias breaks sign-in as soon as the user chooses **Sign in with your organization**. `main.log` says that an address "must be same-origin" as the configured host, and the screen can say **This server isn't set up for sign-in**. Use the host provided to the agency, exactly as provided. Wherever the alias has already shipped, redeploy the profile, then fully quit and reopen the app.

**Draft item 3: "Write the address per user under `HKEY_CURRENT_USER`."**

When the address is set per user or entered in the app, an **Apply settings from your organization?** window appears after sign-in or at every launch while the user has not yet clicked **Allow**, and the app can quit when the user dismisses it. Should the window show an address that is not on the agency's host, check the bootstrap address configured on that device. To stop the prompt across the fleet, deliver the address through machine-wide device management instead.